Tomás, a product manager for a language-learning app, opens a monthly summary from a junior colleague. It shows lessons completed growing 62% over the prior month, an average session of four hours, and device shares of 55%, 38% and 21%. He wants a quick way to decide what to question.

The magnitude checks in the `/validate-data` skill of Anthropic's Data Analyst plugin cover all three cases. For growth rates, the skill asks whether 50%+ month-over-month growth is realistic or whether there is a data issue. For averages, it asks whether the average is reasonable given what is known about the distribution. For percentages, it asks whether segment percentages sum to about 100%.

Applied to this summary, 62% crosses the growth threshold, four hours needs comparing with the session lengths Tomás knows, and the device shares add to 114%. All three numbers need a second look.